**Hunting for spend that has no cost code**

Before closing a report, a team wants to find spend that lacks a project tag value. It should allow for recent edits: when a tag was just changed and the old value or no value shows, a later check is the first step. Rows that name a project but no value reflect the project's state when the usage occurred, such as an upgrade that didn't copy its tags. The tool for listing only valueless rows in the Usage and Cost Analytics API (beta) is the filter for usage with no value.